By eye, the identity provider's address registered for a community theater's program-notes writer seems correct, yet every sign-in to the Claude API is refused. The developer would like to see what the token itself claims.

In Workload Identity Federation (WIF), the JWT's `iss` claim, which identifies who issued it, must equal the registered `issuer_url` exactly, or the exchange fails with `401 authentication_error`. With the token in `$JWT`, this command prints the claim:

```bash
jq -rR 'split(".")[1] | gsub("-";"+") | gsub("_";"/") | @base64d | fromjson | .iss' <<< "$JWT"
```

Hold the output against `issuer_url` byte for byte, including the scheme and any trailing slash. If the token says `https://id.example.com/` and the registered value is `https://id.example.com`, that single character is enough to fail verification.